A large drop in cost with no measurable change in response time is a possible outcome on a Claude API workload with short prompts. The explanation is that the seconds saved by prompt caching grow with the cached part of the prompt, so a long prompt can gain a lot and a short one very little. A workload whose timings stay flat should stop counting caching as a speed improvement and decide on cost grounds whether to retain it.